**Decision guide: does an item belong in the company newsletter?**

The internal-comms skill in Anthropic's anthropics/skills repository includes a company newsletter guide that tells Claude what to put into a company-wide update and what to leave out. It assumes a fairly big organization of 1000+ people with a variety of teams and initiatives. The questions below apply its rules to a candidate item.

**Does the item fit one of the five priorities?** The guide says to focus on these:
- company-wide impact, as opposed to team-specific details
- announcements from leadership
- major milestones and achievements
- information that affects most employees
- external recognition or press

**Does it fall under one of the three things to avoid?** An overly granular team update stays out, and the guide says to save such updates for 3Ps. Information that is relevant only to small groups also stays out, as does duplicate information that has already been communicated.

**Where did the item come from?** For Slack, the guide points Claude to channels with many members and to messages there that collected lots of reactions or lots of thread replies. For email, it points to what executives wrote about company-wide announcements.

**Where does a kept item go?** The guide advises breaking the update into sections of similar things. Its suggested clusters include {product development, go to market, finance}, {recruiting, execution, vision} and {external news, internal news}. It also asks Claude to try to make sure that the different areas of the company are highlighted well.